**Comparison: three DV360 skills that touch measurement**

Display & Video 360 Skills - Automations.app, a plugin in the Claude marketplace for Google Display & Video 360 (DV360), includes three skills whose descriptions involve measurement or reported performance. Each treats the subject differently, as the plugin's listing shows.

In `dv360-campaign-planning`, measurement is a planning criterion. The skill plans campaigns, insertion orders and line items in DV360, and conversion measurement is one of the four things that it plans by. The other three are objective, inventory and audience.

In `dv360-brand-suitability`, measurement is something to audit. Measurement coverage is examined alongside brand suitability, inventory restrictions and exclusions, and the audit leaves targeting unchanged.

With `dv360-attribution-reconciliation`, the work is a comparison of results. DV360 performance is reconciled with reports from Floodlight or Campaign Manager 360, or with commerce or analytics reports.

| Skill | What it does | Where measurement enters |
|---|---|---|
| `dv360-campaign-planning` | Plans | Conversion measurement as a planning criterion |
| `dv360-brand-suitability` | Audits, without changing targeting | Measurement coverage as an audited item |
| `dv360-attribution-reconciliation` | Reconciles | DV360 performance set against other reports |

Inventory also separates the first two skills. The planning skill uses inventory as a basis for the plan, while the brand suitability skill audits inventory restrictions. Of the three descriptions, only the one for attribution reconciliation names Floodlight and Campaign Manager 360.